The two organizations involved in a move to Claude Models on Google Cloud (Anthropic managed), your existing Anthropic organization and the new one, operate independently. Both can serve traffic in parallel, which lets you transfer workloads gradually and on your own schedule. Billing for the existing organization continues as it is now. Check the new offering's rate limits before you shift production traffic, and check its feature support for the features that your code uses.